A finance analyst, Tomás, set up a job for Claude to carry out in the channel his team shares with an outside accounting firm. His admin gave that exact channel access to the company's cloud account, yet the job's requests keep getting refused.

The job is a Claude Tag routine, and the cloud access is a federated connection (one made through **Federated agent access**) held in a bundle. A routine's request with a federated connection can be refused in a Slack Connect channel, meaning one shared with another company, and also in a channel with a guest under the **Channel only** setting. This can happen even when the bundle is attached directly to the channel, so the direct attachment doesn't guarantee that the routine works.

If the routine is still refused, Tomás sets it up in a channel that has no guests and isn't shared, and the bundle gets attached directly to that channel.